A 400 invalid-request error partway through listing a service account's workspaces can come from a stale pagination cursor. The Claude API rejects a cursor that matches no active membership, which happens after the membership is removed, the workspace is deleted or the service account is archived. Starting over from the first page is the fix. The cursor involved is the `page` query parameter of List Workspaces For Service Account, the beta endpoint at `GET /v1/organizations/service_accounts/{service_account_id}/workspaces`.